**What should I actually click on the connector test page, and what counts as passing?**

**Answer:** For sign-up from your connector (beta, part of Signing in with Claude), start with two runs on the claude.ai test page.

As a new user: click **Connect**, choose **Continue with Claude** in Claude's dialog box, and complete the connection. It passes if the pages match the ones you saw on your test server.

As a returning user: log out of your product, go back to the test page, click **Test again**, click **Continue with Claude**, and complete the connection. It passes if you reach the same account that the first run created.